**Q: Our team just got Claude Platform on AWS and I'd like to smoke-test it from a terminal. What URL and headers should the request have?**

Send the Claude Messages API request to the `aws-external-anthropic` host for your Region, on the path `/v1/messages`. Curl signs it with AWS SigV4 under the service name `aws-external-anthropic`, using your access key and secret key, with the session token in a header. The `anthropic-workspace-id` header selects the Workspace for the request.

```bash
curl https://aws-external-anthropic.$AWS_REGION.api.aws/v1/messages \
    -H 'Content-Type: application/json' \
    -H 'anthropic-version: 2026-10-21' \
    --aws-sigv4 "aws:amz:$AWS_REGION:aws-external-anthropic" \
    --user "$AWS_ACCESS_KEY_ID:$AWS_SECRET_ACCESS_KEY" \
    -H "x-amz-security-token: $AWS_SESSION_TOKEN" \
    -H "anthropic-workspace-id: $ANTHROPIC_AWS_WORKSPACE_ID" \
    --max-time 600 \
    -d '{
          "max_tokens": 1024,
          "messages": [{"content": "Hello, world", "role": "user"}],
          "model": "claude-opus-5-5"
        }'
```

On Claude Platform on AWS the model ID is the unprefixed `claude-opus-5-5`.